**Q: Left alone, the Claude SDK's tool runner makes its own message thread. How do I attach one to the thread I created myself?**

Ask your thread helper for it. The SDK helper for message threads (beta header `message-threads-2026-08-12`) has a method that returns a beta tool runner working on that same thread:

- Python: `thread.tool_runner()`
- Ruby: `thread.tool_runner`
- TypeScript and Java: `thread.toolRunner()`
- PHP: `$thread->toolRunner()`
- C#: `thread.ToolRunner(tools)`
- Go: `thread.NewToolRunner(tools)`

C# and Go take the tools as an argument. Keep in mind that once the thread has a response, the helper refuses any turn that changes `tools` or `system`.